A developer at a sports coaching company plans to analyze players' movements from video calls and wants to know how many pictures per second her code must keep up with. The Zoom plugin's raw video capture guide for the Windows Meeting SDK, in the `partner-built/zoom-plugin` folder of the GitHub repository anthropics/knowledge-work-plugins, gives typical arrival rates. Raw video, meaning uncompressed YUV420 (I420) frames delivered to the app, typically comes in at about 30 fps at 720p and about 30 fps at 1080p. Lower resolutions arrive at roughly 15 to 30 fps. These are typical values, so a low-resolution stream may run as fast as a high-resolution one or only half as fast. The guide uses these rates as the reason to process frames quickly, since slow handling drops them.